A marketing tool shows an "Approve / Reject" prompt whenever its agent stops to ask before using a tool. The developer has the buttons working but needs to pass the click back. The same agent also runs overnight with nobody at the screen.

Claude Managed Agents takes the decision as a `user.tool_confirmation` event. It names the paused call through `tool_use_id`, set to the tool-use event's `id`, and carries a `result` of `"allow"` or `"deny"`. In the TypeScript SDK:

```typescript
await client.beta.sessions.events.send(session.id, {
  events: [
    {
      type: "user.tool_confirmation",
      tool_use_id: event.id,
      result: (await approve(event)) ? "allow" : "deny",
    },
  ],
});
```

Here `approve()` is the developer's own function: it can ask a person or apply a rule. For the unattended overnight runs it should produce `deny`, and it should never answer `allow` to every paused call.